A video-subtitling service hands transcripts to its agents and collects the finished caption files afterward. Following an upgrade of its Kubernetes deployment, none of the pods where agents do their work will start, although the same flow worked on the previous release.

The service runs self-hosted Claude Managed Agents and uses the Files API to copy files in and out of sandboxes. On Kubernetes, that setup depends on an image named `cma-filesync`, and sandbox pods can't start without it. One thing to check is whether the image was built for this upgrade.

The required step is to build the `cma-filesync` image from the new release's archive and push it. This applies to every upgrade of a Kubernetes deployment that copies files this way, so the team adds it to its checklist and does it while the old release is still running.